**Postmortem: the empty error field in our agent report**

*What happened.* A Bash job used `ant`, the Claude API's command-line tool, to look up Claude Managed Agents agents and write a report. One lookup failed, and the report's error column was blank.

*The lookup.*

```bash
MSG=$(ant beta:agents retrieve --agent-id agent_011CZZVDfwpymJkThABEftc3 \
  --transform-error error.message --raw-output)
```

*Cause one: the wrong stream.* The `$(...)` capture read stdout. On an API error, `ant` sends everything to stderr: the method, the URL and the response status, then the response body. It also exits with code 1, which the job never checked.

*Cause two: a wrong assumption about the text.* After redirecting stderr, we expected one line and received two:

```text
GET "https://api.anthropic.com/v1/agents/agent_011CZZVDfwpymJkThABEftc3": 404 Not Found
Agent not found.
```

No agent has that ID, hence the 404. `--transform-error error.message` trims the error response to its `error.message` field, and `--raw-output` strips the quotes around it, but the request line is still printed above the message. A further case surfaced in review: an expression given to `--transform-error` that matches nothing makes the CLI fall back to the full response body, so the text after the request line is not always a short message.

*Fixes.*

1. Failure is now detected from the exit code, and stderr is saved for the report.
2. The hard-coded ID is gone. The job asks the API for real IDs, because `ant beta:agents list --transform id --raw-output` emits one bare ID per line, ready for `xargs` or `head`:

```bash
FIRST_AGENT=$(ant beta:agents list --transform id --raw-output | head -1)
ant beta:agents:versions list --agent-id "$FIRST_AGENT" --format jsonl
```